**Q: Grafana's alerting endpoints seem scattered all over. Which URL prefix does what, and what goes in `{am_name}`?**

The grafana-api skill in Anthropic's claude-tag-plugins repository sorts the alerting parts of the Grafana HTTP API into three prefixes:

- `/api/v1/provisioning/` holds the unified-alerting provisioning endpoints.
- `/api/alertmanager/{am_name}/api/v2/` holds the Alertmanager-compatible endpoints.
- `/api/prometheus/{am_name}/api/v1/` holds the Prometheus-compatible read endpoints, which report rule state.

The placeholder `{am_name}` selects the Alertmanager. Use the literal value `grafana` for the built-in Alertmanager, which gives a prefix such as `/api/alertmanager/grafana/api/v2/`. For an external Alertmanager, put its datasource UID in that position instead.